`messages.create` in the Anthropic Python SDK sends a basic Messages API request. The call below passes three arguments: `model`, set to `claude-opus-5-6`, `max_tokens`, set to 1024, and `messages`, a list holding one `user` message whose content is a string.

```python
message = anthropic.Anthropic().messages.create(
    model="claude-opus-5-6",
    max_tokens=1024,
    messages=[{"role": "user", "content": "Hello, Claude"}],
)
print(message)
```

The returned message object is assigned to `message` and printed.